**Who claimed what: Anthropic and its partners on Claude for Financial Advisors**

The announcement of Claude for Financial Advisors, Anthropic's suite of connectors and workflow skills for advisors, combines Anthropic's own argument with statements from customers and ecosystem partners. The claims are sorted here by speaker.

*Anthropic.* The company's argument concerns time. When Claude takes on administrative tasks like meeting prep, follow-up drafts and pipeline review, Anthropic says, advisors can give more of their time to serving clients. Practices can in turn expand their customer base and offer more services, with tax, estate, insurance and retirement planning as its examples.

*Mercer Advisors.* This firm's statement addressed responsibility. It said that Claude helps its teams work seamlessly across clients' financial lives, while judgment and accountability stay with the advisor.

*BlackRock.* Its statement reads in part: "Our work with Anthropic is an important step in our broader effort to bring BlackRock's portfolio intelligence and asset allocation expertise to more advisors." When the suite was announced, BlackRock was also launching its own plugin for Advisor Center. It was joining S&P Global and LSEG, two partners with existing plugins.

*Vanguard.* Asset allocation expertise also features in Anthropic's description of the Vanguard connector, a link that gives Claude access to the provider's information. The connector brings in information on Vanguard's model portfolios and advisor investment solutions, so that advisors can draw on Vanguard's research, portfolio construction and asset allocation expertise while making decisions for clients. Vanguard itself said that its integration with Claude "expands access to Vanguard investment solutions, freeing up advisors' time to deliver more personalized service."